When an interactive UI runs inside a Model Context Protocol (MCP) host, the user, the app, and the host need an agreed protocol for interacting. Features such as messaging in both directions and app tools are part of that protocol. Proposals on these subjects fit the scope of the MCP Apps Working Group, which groups them under the heading App Interaction Model.